**Our marathon sessions never show up in findings. Are they even being checked?**

*Some agents on our self-hosted Claude Managed Agents server produce enormous transcripts. I took it for granted that risk detection covers every session.*

Coverage has limits. A risk detection check sends new or changed sessions to Claude for review, but checks skip very large sessions. Your huge transcripts may therefore have gone unreviewed, and a lack of findings for them says little.

For sessions that are reviewed, the reviewer, Claude Haiku 5.5, can be wrong in both directions. It can overlook risky behavior, and it can flag a session by mistake. Read the evidence attached to each finding before acting, and look at the very large sessions by other means if they matter to you.